The diagnostic order for MCP tunnels on Claude Platform (research preview) follows three layers. First, examine the outbound connection to the tunnel edge. Second, examine the inner TLS, which is the TLS connection from Anthropic to your proxy. Third, examine routing and IP validation toward the upstream MCP server, the server that the proxy forwards requests to. A request through the tunnel can fail at any one of the three.